**A test that expects one status after disconnection**

An integration test that asserts a single status code for requests sent after a customer's connection ends may pass on one run and fail on the next. Claude Platform linked billing, a beta feature, sets no order for the errors here: any request using that connection's access token can be refused in either of two ways. Write the assertion to accept both Claude API errors, namely 403 `user_profile_billing_not_authorized` and 401 `authentication_error`.